Estimating tickets for a sprint, the team behind a municipal-permit guidance chatbot listed five tasks for shortening long conversations: count tokens, detect overflow, prompt for a summary, store it, and resume the answer. Most of that list can be deleted.

With threshold compaction, a beta feature of the Claude Messages API (edit `compact_20260112`, beta header `compact-2026-01-12`), the server handles four steps within the request:

1. It detects that input tokens have reached the trigger threshold.
2. It summarizes the conversation.
3. It creates a `compaction` block holding the summary.
4. It continues the response with the compacted context.

The client has one step, which is appending the response to its messages for the next request. In Python:

```python
messages.append({"role": "assistant", "content": response.content})
```

On that next request, the API drops the content that came before the `compaction` block.